**Q: When the Zoom plugin's example refreshes an access token, the refresh token gets replaced too, yes?**

Yes. The `refreshTokens` helper in the In-Client OAuth example (partner-built Zoom plugin, Anthropic's knowledge-work-plugins repository) POSTs to `https://zoom.us/oauth/token` with `grant_type: 'refresh_token'` and the `refresh_token` stored in the session. It uses the same Basic Authorization header as the code exchange, the base64-encoded `ZOOM_APP_CLIENT_ID:ZOOM_APP_CLIENT_SECRET`. It then overwrites all three stored values from the response:

```javascript
req.session.tokens = {
  access_token: response.data.access_token,
  refresh_token: response.data.refresh_token,
  expires_at: Date.now() + (response.data.expires_in * 1000)
};
```

The access token, the refresh token and the expiry are all replaced, and the helper returns the updated `req.session.tokens`.